**Q: I'm new to this plugin. When the product-legal setup asks about my review process, which question matters most?**

The cold-start-interview skill of the product-legal plugin, in Anthropic's claude-for-legal repository, labels "P0 vs. FYI" the key question of Part 2, its review-process part. A P0 is a launch blocker at your company, while an FYI is something that gets noted without blocking. The skill has Claude draw the line from concrete cases. It asks for an example of something you blocked a launch over, and for an example of something that looked scary but where you said "ship it." It also asks for the thing product managers keep asking about that is almost never a problem.